**I've registered our S3 bucket for Enterprise Frontier Safeguards through the Admin API and created the AWS resources. How do I get Anthropic to verify them from a Python script?**

Activate the External Storage, which is the Admin API's name for Anthropic's record of your bucket. The activation request carries no body, so the Python SDK call takes only the ID:

```python
client = anthropic.Anthropic()

storage = client.beta.organization.external_storage.activate(
    "estrg_01SDCCSbTxrXDpWc1phhtcfK"
)

print(f"status: {storage.status.type}")
```

While the request is running, Anthropic checks three things: the bucket, its KMS key, and the roles for Sealed Safety Data. When all the checks pass, `storage.status.type` becomes `available`, and you can attach the bucket to a workspace. Enterprise Frontier Safeguards is in beta.